**Do Claude Code log events know which trace they belong to?**

*Q: New to OpenTelemetry here. Claude Code sends events to my logging backend and spans to my tracing backend. Do I have to line them up by timestamp?*

No. Once Claude Code's tracing beta is on, any event emitted while a span is active carries that span's `trace_id` and `span_id`. The first value identifies the whole trace and the second identifies the one span, so your backend can match the event to it directly. Tracing is off by default. These variables turn it on alongside event export over OTLP:

```bash
export CLAUDE_CODE_ENABLE_TELEMETRY=1
export CLAUDE_CODE_ENHANCED_TELEMETRY_BETA=1
export OTEL_TRACES_EXPORTER=otlp
export OTEL_LOGS_EXPORTER=otlp
export OTEL_EXPORTER_OTLP_PROTOCOL=grpc
export OTEL_EXPORTER_OTLP_ENDPOINT=http://localhost:4317
```